Why does one kind of addition to `tools` leave Claude's earlier reasoning valid, when the tool set is part of what gets checked? On Claude API models with preserved thinking, for example Opus 5.5 or Claude Haiku 5.5, the check recomputes a record of the conversation and demands a match, but it leaves out a deferred tool as long as nothing has referenced it. Appending such an entry changes nothing that is compared. The flag that gives a tool this status is `defer_loading: true`.